For a list of the REST endpoints that belong to Zoom's Cobrowse SDK, the partner-built Zoom plugin for Claude supplies an inventory whose methods and paths come from the `paths` object of the official Zoom API Hub OpenAPI document. Because the entries are generated from that object, the inventory mirrors Zoom's own document for the Cobrowse SDK product area. It is the file `cobrowse-sdk-api.md`, found among the references of the plugin's rest-api skill in the GitHub repository anthropics/knowledge-work-plugins.